**Q: "on-demand throughput isn't supported". Claude Code, Amazon Bedrock. Fix?**

Change how you name the model. Claude Code needs the model specified as an Amazon Bedrock inference profile ID when this error appears. You can see which inference profile IDs exist in your region with the AWS CLI:

```bash
aws bedrock list-inference-profiles --region your-region
```

Replace `your-region` with your region; the command requires the `bedrock:ListInferenceProfiles` permission. Choose the profile for the Claude model you want and use its ID as the model in Claude Code, for instance with the `--model` flag or with `/model` inside a session. Inference profiles are also worth considering for cross-region access.